**Memory tool: models, platforms and eligibility**

The memory tool is a stable feature of the Messages API, available on every Claude model. It is offered on the Claude API, Amazon Bedrock, Amazon Bedrock (bedrock-runtime), Claude Platform on AWS, Claude Models on Google Cloud (Anthropic managed and Google managed) and Microsoft Foundry. Requests to `/v1/messages` with the `memory` tool are eligible for HIPAA readiness and for zero data retention, though zero data retention restrictions apply to Covered Models. Storage of memory files is client-side, which leaves data retention in the developer's control.